Every outside account is locked out by policy in the AWS organization of a semiconductor maker, and exception requests there take weeks. A developer adding safeguards to the company's chip-documentation assistant hasn't yet picked where the storage will live.

Enterprise Frontier Safeguards (EFS), in beta on Claude Platform on AWS, uses an Amazon S3 bucket that Anthropic reads and writes, so both matters come before setup. First, the developer chooses the cloud account and region for the bucket, checking the list of supported AWS regions. Anthropic's recommended bucket region is `us-east-1`. Second, if the lockout is enforced with resource control policies (RCPs), the AWS policies that can block outside accounts, the developer should ask early for an exception for Anthropic's AWS account. Filing that request at the start keeps the company's slow approval queue from holding up the rest of the work.